**In what order does the Anthropic SDK look for credentials?**

*My environment has an API key, a profile and federation variables. Which one does the client pick?*

The Anthropic SDK for the Claude API checks five tiers and stops at the first one that produces a credential:

1. Arguments passed to the client constructor
2. `ANTHROPIC_API_KEY` or `ANTHROPIC_AUTH_TOKEN`
3. A profile named explicitly through `ANTHROPIC_PROFILE`
4. The environment variables for Workload Identity Federation, the feature that trades your identity provider's JWT for a short-lived Anthropic token
5. The implicit active profile

In your setup the API key is used, unless you passed credentials to the constructor. Profiles appear twice: one selected with `ANTHROPIC_PROFILE` outranks the federation variables, while the implicit active profile comes after them.